**Decision guide: which Linked billing task comes next?**

A team adopting Linked billing in Claude Platform OAuth has work in three areas: the button in its application, the app's lifecycle, and customer support. Match your situation to a case below.

**You are deciding whether to depend on it.** Weigh its status first. Claude Platform OAuth is a Beta Service, provided as prerelease software under your agreement with Anthropic, such as the Commercial Terms of Service, and the Service Specific Terms. Endpoints, parameters, and behavior can change during the beta, and the service might not be suitable for production use.

**You have no button yet.** On a web page, use the `<a>` element with the `claude-button` class and the button CSS. In a mobile or desktop app built without HTML, use the `claude-logo.svg` file with the same colors and sizes, and hide the logo from screen readers because the words already name the button.

**You want people to try the app.** Linked billing lets you add test users.

**You are ready to release it.** Publishing the app is one of the steps open to a Linked billing developer.

**The app needs an edit, or you no longer want it.** You can change it or delete it. These steps, along with test users and publishing, are covered by Anthropic's page "Test and publish your app."

**You expect customer questions.** Study what customers see, which comes down to three things: the approval page, the spend caps, and the emails. A developer needs to know all three to support the people using a Linked billing app. Anthropic's page "What your customers see" is the place to learn them.